A QA engineer is writing test cases for a tool that reports what step Anthropic took when it tells an organization that it has acted. He wants one test per possible outcome and wonders whether that is enough.

Anthropic's beta Compliance API describes the outcome with `BetaComplianceReviewNoticeAction`, the action that an `action_taken` review notice reports. It is one of three types: `BetaComplianceReviewWarningLetterAction`, `BetaComplianceReviewOrganizationBannedAction` or `BetaComplianceReviewOtherAction`.

Three tests cover the documented types, but they leave a gap. According to the API documentation, new types of action can appear, and callers should accept a type that they don't know. The engineer adds a fourth test, which gives the tool an `action_taken` notice with an unfamiliar action type and checks that the tool accepts it instead of failing.